While testing late one night, a graduate student named Rafael finds a way to make Claude Code do something it clearly should have prevented. His first impulse is to write it up on his blog and post the link on social media.

A security vulnerability in Claude Code should not be disclosed publicly like that. The right channel is Anthropic's HackerOne program, where reports are submitted at:

```
https://hackerone.com/4f1f16ba-10d3-4d09-9ecc-c721aad90f24/embedded_submissions/new
```

Rafael's report should include detailed reproduction steps. After submitting, he should allow Anthropic time to address the issue before any public disclosure, so the blog post has to wait.